One million tokens read from the prompt cache cost $0.50 USD on Claude Opus 5 and $0.20 USD on its migration target, while other token types move the opposite way. A million input tokens go from $5 USD to $8 USD, and a million output tokens go from $25 USD to $40 USD. The $8, $40 and $0.20 figures are the prices of Claude Fable 5.2 (`claude-fable-5-2`).